**`still_queued`, `Query.interrupt()` and `interrupt_receipt_v1`**

`still_queued` is a field that version 0.3.205 of the Claude Agent SDK for TypeScript added to interrupt control responses. It lists the UUIDs of queued async messages that will still run after the interrupt. In the same release, `Query.interrupt()` began returning the typed receipt, and `system/init` began advertising an `interrupt_receipt_v1` capability so that clients can detect the feature.